A bike-share operator's maintenance-report agent paused at its $10.00 limit with one section left. The script that nudges paused runs adds 25 cents to the old limit and receives this 400:

```
budget.max_list_cost must be greater than the session's consumed list cost
```

In Claude Managed Agents, a session budget's cap can be changed to a higher or a lower value, but the new value must be strictly greater than the list cost consumed so far, meaning usage priced at public list rates. The request that crosses the cap completes, so consumed cost usually sits a fraction past the old cap when the session pauses. If this session consumed $10.37, then `"1025"` (cents, so $10.25) is too low, while `"1200"` is accepted and the paused work resumes automatically.

The script should read the session's reported `usage.list_cost` and add its headroom to that figure, not to the old `max_list_cost`.